Claude API OpenTelemetry export, the feature that sends spans to an observability platform, supports these models, grouped by family:

- **Opus:** `claude-opus-5-6`, `claude-opus-5-5`, `claude-opus-5`, `claude-opus-4-8`, `claude-opus-4-7`, `claude-opus-4-6`, `claude-opus-4-5-20251101`
- **Sonnet:** `claude-sonnet-5-6`, `claude-sonnet-5-5`, `claude-sonnet-5`, `claude-sonnet-4-6`
- **Haiku:** `claude-haiku-5-5`, `claude-haiku-4-5-20251001`
- **Fable:** `claude-fable-5-2`, `claude-fable-5-1`, `claude-fable-5`
- **Mythos:** `claude-mythos-5-2`, `claude-mythos-5-1`, `claude-mythos-5`, `claude-mythos-preview`

The feature is stable, and Opus has the longest list, with seven supported model IDs.